**Q: Can I keep the `fallbacks` parameter on my request while also using the Claude SDK's refusal middleware, as a second safety net?**

No, the two can't be combined on a request that the middleware handles. With the beta client-side refusal fallback middleware registered (for example `BetaRefusalFallbackMiddleware` in Python), a beta Create a Message request that sets `fallbacks` raises an SDK error. The failure is local: it happens before anything is sent, so the Claude API never receives the request.

To use the middleware, take `fallbacks` off the request and give those entries to the middleware's own fallback list. That list uses the same shape as a `fallbacks` entry, and the middleware tries its items in order after a refusal.